**A door in my RPG Maker MV game won't open and I can't figure out why. Is that the sort of question the skill in Living World Kit Lite is built for?**

It is. The skill in oasis-b's Living World Kit Lite for RPG Maker plugin is called rpg-maker-project, and its description names this very case: a user asking why an event, door, quest or switch does not do what they expect. The skill is also intended for other situations, including when someone is working on an RPG Maker MV or MZ game, asks how something in their project works, or wants bugs found. A stuck door in an MV project falls within its stated purpose.